**Who pays for batched work?**

Your organization does. If your app uses Claude Platform linked billing (beta) and queues work through Message Batches on the Claude API, the requests in a batch can't be charged to a linked customer. One that tries produces a result of `errored` with `invalid_request_error`; send it billed to you instead. An organization limited by Anthropic to billing customers can't apply that fix.